# Glossary: terms behind encryption key and storage webhooks

The entries below apply to organization webhooks on the Claude API, which are in beta.

**External key.** The Admin API's name for a customer-managed encryption key (CMEK). Its webhook events are `external_key.failed` and `external_key.recovered`, and its ID in `data.id` begins with `ekey_`.

**External Storage.** The Admin API's name for a bucket used as customer-owned storage. Its events are `external_storage.failed` and `external_storage.recovered`, with a `data.id` that begins with `estrg_`.

**KMS.** Your key management service, which allows or refuses Anthropic's use of your key.

**Refusal.** What starts the key events. Anthropic sends `external_key.failed` when the KMS keeps refusing its use of a key, for example after someone disables the key or removes Anthropic's access. No test event exists.

**Outage or timeout.** A KMS problem that doesn't count as a refusal. During one, you might receive neither key event.

**Daily check.** Anthropic's check of your buckets, which starts the storage events. It covers every bucket that a workspace uses for Sealed Safety Data, plus every draining bucket. For a bucket that receives only Transcripts and Safety Cases, don't rely on the storage events.

**`draining`.** The status of a bucket that workspaces have stopped using.

**Failure and recovery emails.** Messages that Anthropic usually sends alongside the events when a key or bucket fails or recovers. They go to organization members who can manage encryption keys, such as those with the `admin` role. The bucket emails don't require you to have a key. A key failure email names workspaces that the KMS recently refused, but the list might be incomplete.